**`Claude_pzs8sxrjxfjjc` is at risk between removal and provisioning**

`C:\Users\<user>\AppData\Local\Packages\Claude_pzs8sxrjxfjjc` is a per-user folder that Windows can delete after the standard Claude Desktop on third-party (3P) package is removed and before the offline package is provisioned. A user signing in is one event that can trigger the deletion. No user has Claude Desktop during that gap. The administrator makes sure that nobody signs in to Windows, signs out, or restarts the device until provisioning succeeds.